Having read his museum's exhibit notes into LlamaIndex, Olu, a volunteer developer, now holds a `documents` variable and nothing to ask questions of. He starts sketching his own lookup table of passages and suspects that a shorter route exists.

The missing step is indexing. In the Claude Cookbook notebook "RAG pipeline with LlamaIndex" (March 1, 2024), a basic Python pipeline for document retrieval and question answering with Claude Opus 5.5, loaded documents are turned into an index with `VectorStoreIndex`, imported from `llama_index.core`:

```python
from llama_index.core import SimpleDirectoryReader, VectorStoreIndex

documents = SimpleDirectoryReader("./data/paul_graham").load_data()
index = VectorStoreIndex.from_documents(documents)
```

By this point the notebook has already assigned `Settings.llm`, `Settings.embed_model` and `Settings.chunk_size = 512`, so Olu does the same before indexing. The path shown is the notebook's sample folder, which he changes to his own. The `index` object is what the query engine is created from in the next step.